**We're still on claude-haiku-4-5-20251001 and claude-sonnet-4-6. I figured fine-grained tool streaming needs a 5-series Claude model?**

Both of yours are supported. Fine-grained tool streaming, the Claude API feature that streams tool input unbuffered and unvalidated when a tool sets `eager_input_streaming` to `true`, works with these models:

- Opus: `claude-opus-5-6`, `claude-opus-5-5`, `claude-opus-5`, `claude-opus-4-8`, `claude-opus-4-7`, `claude-opus-4-6`, `claude-opus-4-5-20251101`
- Sonnet: `claude-sonnet-5-6`, `claude-sonnet-5-5`, `claude-sonnet-5`, `claude-sonnet-4-6`
- Haiku: `claude-haiku-5-5`, `claude-haiku-4-5-20251001`
- Fable: `claude-fable-5-2`, `claude-fable-5-1`, `claude-fable-5`
- Mythos: `claude-mythos-5-2`, `claude-mythos-5-1`, `claude-mythos-5`, `claude-mythos-preview`

On any of them, the streamed JSON can be partial or invalid, so guard your parse.